**Which Fable model the `fable` alias gave**

A compiler team at a chip designer saves its hardest, longest-running jobs for Fable and selects it in Claude Code with `/model fable`. Mei notices that her laptop and an old build server report different Fable versions in `/status`.

The `fable` alias, a short name that Claude Code resolves to a model version, changed with the Claude Code release:

| Claude Code version | `fable` resolved to |
| - | - |
| Before v2.1.154 | Fable 5, on every provider |
| v2.1.257 | Fable 5.1 |
| v2.1.321 | Fable 5.2 |

Both changes, to Fable 5.1 and to Fable 5.2, excluded Claude apps gateway sessions. Outside such sessions, Mei can bring the server to v2.1.321 or later to get Fable 5.2. On a third-party provider she can instead pin one model ID for the alias with `ANTHROPIC_DEFAULT_FABLE_MODEL`.